**Code review: a Python report built on Security posture results**

The following Python snippet processes `posture`, the parsed JSON from the Compliance API endpoint `GET /v1/compliance/organizations/{organization_id}/security_posture`, and `previous`, an earlier response.

```python
if posture["evaluated_at"] > previous["evaluated_at"]:
    for c in posture["controls"]:
        if c["display_name"] == "Directory sync (SCIM)":
            sync_on = c["current_value"] == "On"
        if "attestation" not in c:
            unattested.append(c["id"])
```

**Line 1.** This compares timestamps as strings. A time in this response has either six fractional digits or no fractional part, so two values can differ in format. Parse both and compare the parsed times.

**Line 3.** `display_name` is English display text, and its wording can change. Match on `id` instead, here `directory_sync_enabled`. A control's `id` is identical across organizations and never changes.

**Line 4.** `current_value` is display text too, as is `desired_state`, and `current_value` is `null` on a manual control or when no value was read. For a comparison in code, take the control's `setting_name` and look it up in the effective settings of the same organization. Handle a `null` `setting_name`, a lookup that finds nothing, and two controls that point to the same setting.

**Line 5.** This condition is never true, because every field is always present and an empty one is `null`. Changing it to `c["attestation"] is None` fixes the test but not the conclusion. The field is `null` whenever `status` is `descriptive`, `not_applicable` or `not_evaluated`, and in some further cases, so `null` is no proof that nobody attested. The list name `unattested` claims more than the data shows.